Farah, a freelance data analyst, switches between two AI tools and keeps copying the same instruction folders from one tool's directory to the other's. She asks the maintainer of one tool whether a shared location is officially required.

It is not. The Agent Skills specification, which describes skills as directories with a `SKILL.md` file, does not mandate where skill directories live and only defines what goes inside them. However, the `.agents/skills/` paths have emerged as a widely adopted convention for cross-client sharing:

```
<project>/.agents/skills/
~/.agents/skills/
```

When a client scans these paths, skills installed there by other compliant clients become visible to it automatically, and vice versa. If the maintainer adds that scan and Farah's other tool follows the same convention, one copy of her `data-analysis` skill in `~/.agents/skills/` serves both.